Simple parts lookups and tricky fault diagnoses share one newly added model at an elevator-maintenance firm. The developer wants agents on the self-hosted Claude Managed Agents server to choose how hard the model works, with a middle setting when an agent says nothing.

Three fields of the model's `models.settings` entry cover this. `effort_supported` says whether the model accepts an effort level. `effort_levels` lists the accepted levels, drawn from `low`, `medium`, `high`, `xhigh`, and `max`. `effort_default` is the level of a session whose agent names none, and it must be one of `effort_levels`.

With `effort_supported: true`, `effort_levels` is required on a model with no built-in levels, and `effort_default` is required on a model with no built-in default.

```yaml
models:
  settings:
    lift-helper:
      fast_supported: false
      effort_supported: true
      effort_levels: [low, medium, high]
      effort_default: medium
```